A warehouse system executes pick orders that a helper agent requests. Occasionally the client receives an error result for a call it has never seen, then receives the call itself, and starts a pick that should never happen.

The helper is a subagent in Claude Managed Agents (beta, header `managed-agents-2026-04-01`). With async tools, its calls that wait on you reach the primary thread's stream. If the server closes such a call, or you deny it, a copy of the error result also appears on the primary thread's stream. That copy can come before the call's own event.

The client should remember which calls already have results, including calls it hasn't seen yet, and never start a call that has one. The copy is not guaranteed: if the subagent's thread is archived, its call might get no copy.